An aquarium-supply shop wants each flagged message labeled with the system it came from: the storefront bot on a workspace key, the nightly restock job on a service account, or an employee's experiments.

On Claude Platform, the beta Safety Cases API supplies this in the `actor` field when reading a message listed in a Safety Case, the record Anthropic sends for review. The credential that sent the message decides the type:

| Credential | `actor` type | Fields |
| --- | --- | --- |
| Workspace key | `api_actor` | `api_key_id` |
| Service account | `service_account_actor` | `service_account_id` |
| Personal key or user sign-in | `user_actor` | `user_id`, `email_address` |

For employees, the label should rest on `user_id`. The `email_address` is always `null` in an organization with no parent organization, and it can be `null` in others. A message with no recorded sender has `actor` set to `null`.